**Q: Can I close the pods' direct path to Anthropic as soon as the forward proxy is configured? Running Claude Enterprise MCP tunnel, Helm.**

Wait until you've proven that every pod uses the forward proxy. A tunnel client that lacks the proxy's address still connects straight to Anthropic, and it gets cut off once the egress policy closes that route. After the rollout ends and no old gateway pod remains, run this on each one:

```bash
kubectl -n mcp-tunnel exec <pod> -c tunnel-client -- \
  /tunnel-client doctor --config /etc/tunnel-client/config/tunnel-client-config.yaml
```

A pass means both `relay.anthropic.com` hostnames have a `path` line naming the forward proxy and an `auth` line beginning with `OK`. Only then make the second egress policy change, the one that removes the direct route.